**When has the agent finished with my request?**

A script hands a task to an agent in Claude Managed Agents (beta) and needs to know when to move on. Tool calls and text may arrive for a while, because the platform first builds a sandbox, then lets Claude choose tools, executes them, and streams each update. Once the agent has no work left, it goes idle, which is the fifth and final stage. It reports this on the session's event stream with an event whose type is `session.status_idle`.